# Five misconceptions about Claude Managed Agents

Each belief below is wrong for Claude Managed Agents under the `managed-agents-2026-04-01` beta.

**"You have to install an SDK."** Raw HTTP works. A cURL command with the API key in `x-api-key` (usually read from `ANTHROPIC_API_KEY`) and a JSON body marked `Content-Type: application/json` can create every resource needed to start a session.

**"A session can be started first and given an agent later."** The order is fixed the other way round. A session needs an agent that already exists, so `POST /v1/agents` comes first, and the `id` it returns, such as `agent_abc123`, is passed to `POST /v1/sessions`.

**"The model and prompt are session settings."** They are agent settings: `model`, `system` and `tools` are top-level fields of the agent request. A session that needs different values can use the `agent_with_overrides` form of its `agent` field, and the change lasts for that session alone.

**"A general-purpose agent should have the web switched on, just in case."** The web tools, `web_fetch` and `web_search`, should be enabled only when the job as described needs the web. An open-ended job keeps them off in the agent toolset entry:

```json
"configs": [
  { "name": "web_fetch", "enabled": false },
  { "name": "web_search", "enabled": false }
]
```

Whoever builds such an agent for someone else should explain how to turn them on, which is to set `enabled` to true.

**"The `auto` permission policy never stops to ask."** Under `"permission_policy": {"type": "auto"}`, a tool call can pause until the developer approves it. When nobody is watching the run, the right answer to a pause is `deny`. Replying `allow` to every paused call is never acceptable.